**Q: A colleague cleared a `transcripts_support` failure on Google Cloud Storage by following the message and resending. I keep resending for our S3 bucket and get nowhere. What's different?**

The two bucket types are handled differently. This applies to the Admin API attach request for customer-owned storage in Enterprise Frontier Safeguards (beta), when it returns a 400 with `error.details.error_code` set to `storage_verification_failed` and `error.details.failed_checks` holds one object whose `check` is `transcripts_support`.

On Google Cloud Storage, you do what the object's `message` says and send the request again, as your colleague did. On Amazon S3, sending the request again doesn't help. The `message` says why, and "Troubleshooting for customer-owned storage" says what to do.